**From a remote MCP server URL to a working Claude connector**

A person holding the URL of a trusted remote MCP server can make it usable in Claude by supplying that URL and a display name for the connectors list. Claude detects the server's authentication settings and presents them for review, and they can be changed if the server needs something different. After the authentication options are set and "Add" is clicked, connecting proceeds just as it does for a connector from the Connectors Directory. This flow creates a custom connector, and it begins at "Add," then "Custom," then "Web."